`client.messages.create` is the Anthropic Ruby SDK method that makes a Messages API call to Claude, on a client built with `Anthropic::Client.new`. The quickstart passes it three keyword arguments. `model` takes a constant such as `Anthropic::Model::CLAUDE_OPUS_5_6`, `max_tokens` is written in snake_case with the value 1000, and `messages` is an array of hashes that each have `role` and `content`.

```ruby
require "anthropic"

client = Anthropic::Client.new

message = client.messages.create(
  model: Anthropic::Model::CLAUDE_OPUS_5_6,
  max_tokens: 1000,
  messages: [{role: "user", content: "What is geothermal energy?"}]
)
```